**Our services already report to Datadog, and sister teams use Dynatrace and New Relic. Can Claude API calls show up in those tools too?**

Yes, all three can receive them. Datadog, Dynatrace, and New Relic are Anthropic partner platforms for the OpenTelemetry traces that the Claude API and the Anthropic SDK produce. Datadog offers AI-powered observability and security, Dynatrace offers observability built for the age of AI, and New Relic is an intelligent observability platform.

A trace is the whole record of one request through your system, made of steps called spans. You can see each Claude request inside your application's own traces, linked to the user or feature that sent it. Setting up both SDK tracing and API tracing puts a request's SDK spans and API spans in a single trace.